Availability of file checks is limited in two ways. First, this Inference hooks feature is in beta and is offered to Claude Enterprise organizations. Second, not every such organization qualifies: some can't use it, and organizations on a HIPAA-ready Enterprise plan are one example. Where file checks are available, they send the details of covered claude.ai uploads to the organization's AI security server, which can allow or deny each upload before it is stored or reaches Claude.